Finding out which Claude models Amazon Bedrock offers in a particular AWS region takes one command in the AWS CLI. The region of interest goes after `--region=`, and the example here checks `us-west-2`. The July 2, 2024 Claude Cookbook guide on retrieval augmented generation records the command for this job as `aws bedrock list-foundation-models`, run with `--by-provider anthropic` and a `--query` option:

```
aws bedrock list-foundation-models --region=us-west-2 --by-provider anthropic --query "modelSummaries[*].modelId"
```